**Adding a mod's hook only when it's needed**

*Q: Two questions from a Claude Code mod author. Do I have to register every hook up front? And is `$.audio.speak` any use to my Windows users?*

A: You don't, and it is. Claude Code 2.1.359 (January 5, 2027) added support for mods calling `on()`, the call that adds a hook, from any hook. A mod can therefore wait and add a hook only once it is needed, from inside another hook. The same release added Windows support to `$.audio.speak` in mods. Both changes arrived in 2.1.359, so if either fails for one of your users, have them run `claude --version` to see which version of Claude Code is installed.